Some prop changes could go either way: sunglasses coming off mid-shot might be handled by the prompt's action line, or the reference image showing them on might override it. A new reference image would cost about 24 credits, so the choice belongs to the user. Claude is to put both options in the plan summary shown before generation, paying for the new image or trusting the action line at the risk of the reference winning. This is the borderline branch of the decision tree in the QuickDesign skill's narrative-arc reference.